Goal selection is the first decision in the `/claude-api hillclimb` workflow, the loop that runs a fixed eval on a Claude-powered app, reads the failures, changes the code and runs again. The user is asked what the loop should optimize, and the question lists the metrics and performance (perf) fields that the eval actually records. Four options are offered: raise the headline metric, cut cost per request, cut latency, or move to another model. The answer comes ahead of every other planning question because the loop behaves differently for each goal.